A price-comparison site runs an unattended agent every night to research competitor listings. The developer worries that one night's run could wander and spend far more than usual while nobody is watching, and wants a $5 ceiling on each run.

In Claude Managed Agents (beta header `managed-agents-2026-04-01`), a scheduled deployment launches a session on each cron firing, and it accepts the same `budget` object that a session does:

```json
{
  "budget": {
    "type": "limit",
    "max_list_cost": {"amount": "500", "currency": "USD"}
  }
}
```

The `amount` is a string in cents, so `"500"` means $5, and `USD` is the only accepted `currency`. At fire time the cap is copied onto the newly created session, which then behaves exactly like any other budgeted session. Each night's session therefore receives its own $5 cap rather than a share of one deployment-wide total.